**Changing the spinner color and main text colors in Claude Code**

To give the Claude Code spinner and the assistant label a different color, change the primary brand accent, whose token name in a custom theme is `claude`. Ordinary foreground text has its own token, `text`. Words that sit on a colored background, such as those in a status badge, follow a third token called `inverseText`. A custom theme is a JSON file in `~/.claude/themes/`, and these names are keys in its `overrides` map:

```json
{
  "name": "Violet",
  "overrides": {
    "claude": "#a78bfa",
    "text": "#f5f5f5",
    "inverseText": "#000"
  }
}
```